On the `SessionCreateParams` builder, four methods cover a basic Claude Managed Agents (beta) session in the Java SDK. `.agent(...)` sets the agent reference, `.environmentId(...)` takes the environment's ID, `.asyncTools(...)` handles async tools, and `.title(...)` names the session. The built params are passed to `client.beta().sessions().create(...)`:

```java
var params = SessionCreateParams.builder()
    .agent(agent.id())
    .environmentId(environment.id())
    .asyncTools(BetaManagedAgentsSessionAsyncToolsEnabledParams.builder().build())
    .title("Quickstart session")
    .build();
var session = client.beta().sessions().create(params);
```

The referenced agent must exist before this call.